**Delete Plugin (Claude API)**

Delete Plugin is the Claude API endpoint that permanently deletes a Plugin along with every version it holds, exactly as when an administrator deletes it in claude.ai.

```
DELETE /v1/organizations/plugins/{plugin_id}
```

The Plugin may belong to the organization or to a member, and that includes a member who has since left the organization. Anthropic's API reference warns against deleting a Plugin only because your pipeline did not create it, since a member or an administrator might have added it in claude.ai.